Lost prompt cache hits and a context window that fills faster than expected can share a cause in a Claude Messages API application. Switching the `type` of the reasoning setting from one request to the next makes cached messages miss, and it is among the changes that invalidate the cache. Meanwhile Claude's reasoning takes room in the context window, and models differ in which reasoning blocks from earlier turns they keep. The feature behind both effects is thinking, in which Claude works through a problem before it answers.